An aggregate score says that cases failed in an eval run of a Claude-powered app, while the record of each case shows how they failed. Picking the next code change from patterns in the aggregates skips the step that reveals the real problem. For that reason, reading the actual transcripts, not just the summary stats, is one of the disciplines that determine whether eval hill-climbing (`/claude-api hillclimb`) works.